Claude's Message Batches API trades an immediate response for a lower bill. Messages API requests submitted to `POST /v1/messages/batches` are processed asynchronously and charged at 50% of standard prices. A batch, meaning one submitted group of requests, usually completes within 1 hour, and the maximum is 24 hours. The API fits work whose answers can be collected later, and schedules should allow for the full 24 hours.